Stopping unknown clients from receiving requests, keeping systems along the way from reading or changing payloads, and blocking unauthorized tool use are three separate jobs. For traffic between Anthropic and a tunnel stack in your network, Claude Enterprise gives each job its own layer. A connect token on the tunnel client's outbound TLS connection handles the first. Encryption from Anthropic to your proxy, called the TLS session, handles the second. OAuth sign-in on every Model Context Protocol (MCP) server handles the third. These are the protection layers of an MCP tunnel, and they don't remove every threat.